**Q:** Aren't "Unlinked" and "Not linked" the same thing? I see both labels on the User profiles page in the Claude Console.

**A:** They describe different histories. In Claude Platform OAuth linked billing (beta), a connection is the record tying a customer's Claude organization to a user profile in your organization. The page labels each profile accordingly:

- **Linked**: it has an active connection.
- **Unlinked**: it had a connection, which has since ended.
- **Not linked**: it has never been linked.

The fact that you see these labels means you hold the Admin role. The statuses and the **Unlink** action are visible only to organization members with that role, so colleagues in other roles won't find them on the page.